**Worked example: three requests about one checkout page**

Suppose a designer has drafted a mockup of a checkout page and uses Design, a plugin for Claude listed in the Claude Marketplace. Three example prompts from the plugin's listing fit this situation. The order below is illustrative, and each prompt is a separate use of the plugin.

*First request: design critique.* The designer wants a general review of the draft and writes:

"Review this mockup for usability issues and consistency with our design system"

This asks for two checks, one on usability and one on whether the mockup agrees with the team's design system.

*Second request: UX writing.* The page also needs words for the moments when something goes wrong. Microcopy is the term for such short pieces of interface text, and an error state is what the interface shows when a step fails. The listing's UX writing prompt covers this case:

"Write microcopy for our checkout flow error states"

Unlike the critique prompt, this one asks for new text and does not request an evaluation of existing work.

*Third request: accessibility audit.* The designer then returns to evaluation, this time against a named accessibility standard and level:

"Audit this page design for WCAG 2.1 AA compliance issues"

Where the critique measured the draft against usability and the team's own design system, the audit prompt measures the page design against WCAG 2.1 AA.